An interview transcript or a brief outline can serve as the input, and a blog post, article or thought leadership piece is the output. Anthropic's case study calls this use long-form content generation and says Claude powers it. The product offering it is Copy.ai, a go-to-market AI platform that had adopted the Claude 3 models Opus, Sonnet and Haiku when the case study was written.